The string `"2026-03-18T14:05:22Z"` in a Claude Managed Agents webhook body tells the receiver when the reported event took place. An application that builds a history of what happened to a session, with entries such as `session.status_run_started` and `session.status_idled`, would stamp each entry with this value. It is the occurrence time and not the delivery time. The field that holds it is `created_at`, found at the top level of the payload rather than under `data`:

```json
"created_at": "2026-03-18T14:05:22Z"
```